**Review of a federation rule for pods with changing names**

*Change under review:* a Workload Identity Federation rule that lets Kubernetes workloads call the Claude API with JWT-SVIDs, the short-lived identity tokens issued by Idira Secure Workload Access (SWA). Their SPIFFE IDs end with a pod name. The proposed `subject_prefix`, the rule field matched against the token's `sub` claim, is:

```
spiffe://prod.example.com/k8s-nodegroup/ns/my-namespace/sa/my-service-account*
```

**Blocking: the slash is missing.** Replacing the trailing pod or container name with `*` is the right approach. However, a `subject_prefix` ending in `*` admits every workload whose SPIFFE ID begins with that prefix. As written, `my-service-account-2` would also get access. Please use:

```
spiffe://prod.example.com/k8s-nodegroup/ns/my-namespace/sa/my-service-account/*
```

**Question: where does the name sit in the ID?** The fix above assumes the pod name comes last. If it appears earlier, the `*` belongs at that earlier position, and the rule needs a `condition` that checks the remainder of the ID.

**Request: confirm the template.** This deployment uses a custom SPIFFE ID template. Writing the rule from the ID we expect is fine, but decode a real JWT-SVID afterward and compare its `sub`. Do that with `kubectl exec` in the application container (on VMs or bare metal, as the workload's user). Keep the token out of online JWT decoders, since it works as a credential while it is valid.